**A higher inference bill after moving from 0.18.0 to 0.20.0**

If your inference provider charges more for the same agents after an upgrade to self-hosted Claude Managed Agents 0.20.0, look at two tool types. An agent that fetches ten URLs triggers ten additional billed model requests, one per `web_fetch` call. An agent connected to MCP (Model Context Protocol) servers can send larger requests, with as much as 256 KiB of additional tool input schemas in each. Overflowing the context window terminates the session, so limit each agent's enabled MCP tools to the ones it requires.